The slides from a logistics company's all-hands meeting are full of in-house abbreviations, and Ingrid, who is turning them into text through the Claude API, doesn't want guessed expansions in the result.

The narration prompt in the Claude Cookbook recipe "Working with charts, graphs, and slide decks" addresses this. It casts Claude as the presenter and tells it to stay away from anything it isn't exactly sure of. The recipe's example, run on `claude-sonnet-5-5` with the Anthropic Python SDK, opens like this:

```
You are the Twilio CFO, narrating your Q4 2023 earnings presentation.
The entire earnings presentation document is provided to you.
Please narrate this presentation from Twilio's Q4 2023 Earnings as if you were the presenter. Do not talk about any things, especially acronyms, if you are not exactly sure you know what they mean.
```

The prompt should be adjusted to the nature of the deck while its structure stays largely the same. Ingrid swaps in her company's head of operations and the all-hands meeting, and keeps the line about acronyms.